Better accuracy and more consistent output in ticket classification can come from showing Claude what a correct answer looks like. A developer adds several sample support requests to the prompt, each followed by the one-sentence summary in `<summary>` tags and the label in `<intent>` tags that it should produce. This technique of illustrating the format with examples is known as few-shot prompting.